A weather-data company hands out a separate API key to each project that uses Claude Code: one for the mobile team, one for the ingestion pipeline, one for internal tools. Budgets are set per project, so a list of spending per person does not help the developer preparing the review.

The cost endpoint of the Usage and Cost Analytics API, which is in beta, can break Claude Code cost down by key. The per-user form of the query is `products[]=claude_code&group_by[]=actor`. Keeping the product filter and changing the grouping from `actor` to `api_key_id` gives cost by API key:

```text
products[]=claude_code&group_by[]=api_key_id
```

Since each project has its own key, the groups line up with the budgets. The legacy Usage and Cost API's `/v1/organizations/cost_report` groups costs by workspace or description, so the per-key Claude Code view comes from the beta API.